**The `insufficient_scope` challenge in MCP authorization**

`insufficient_scope` is the error that a Model Context Protocol (MCP) server should return over HTTP when an access token is valid but lacks a needed scope (a named permission such as `mcp:tools`). It arrives with status 403:

```http
HTTP/1.1 403 Forbidden
WWW-Authenticate: Bearer error="insufficient_scope",
                         scope="mcp:tools",
                         resource_metadata="https://your-server.com/.well-known/oauth-protected-resource/mcp"
```

On receiving it, the MCP client should start a step-up authorization flow. It asks for the scopes in the challenge plus the scopes that it requested earlier, and it should limit how often it retries.